**A user uploads a knee MRI and asks what is wrong**

Someone sends a knee MRI to an assistant built on Claude Sonnet 5.6, hoping for a diagnosis. The model was not designed to read scans of that complexity, and CTs fall in the same group. It can analyze general medical images, but even then its response does not take the place of a professional's advice or diagnosis. This boundary is the healthcare applications limitation of Claude vision.